Looking at a 60-turn transcript from a museum audio-guide chatbot, a developer counts dozens of old one-reply notes like "the visitor is now in the sculpture hall." She wonders whether each is still billed on every request.

If those notes are turn-scoped system messages in the Claude Messages API (`role: "system"` with `clear_at: "next_user_message"`), they are not. As soon as a later user message exists, such a message is cleared. It keeps its place in the `messages` array but renders nothing, so the model doesn't receive its text, and it costs no input tokens on that request or any later one.

There is no saving in pruning them, and cleared messages should be resent verbatim as part of the history. Turn-scoped messages are a beta on the same models and platforms as other mid-conversation system messages, enabled by the `mid-conversation-system-clear-at-2026-08-21` beta header.